# Test Plan: Verifying June 30, 2026 Behavior in a Support Assistant

The assistant under test calls Claude Sonnet 5 (`claude-sonnet-5`) directly on the Claude API for ticket tagging and uses Claude Managed Agents sessions for longer investigations. Each case checks a behavior released on June 30, 2026.

**Case 1: sampling parameters.** Send a Claude Sonnet 5 request with `temperature` at a non-default value, then repeat for `top_p` and `top_k`. Expect a 400 error each time. This rejection was one of three behavior changes to handle when migrating to Claude Sonnet 5. A control request that omits all three parameters should not hit it.

**Case 2: override isolation.** Create a session whose `agent` carries `type: "agent_with_overrides"` and a replacement system prompt. Create a second session without overrides. Expect only the first to use the replacement, because an override of the model, system prompt, tools, MCP servers or skills applied to a single session and left the agent unchanged.

**Case 3: text previews.** Open `GET /v1/sessions/{session_id}/events/stream` twice, once with the `event_deltas[]` query parameter and once without it. Event deltas were opt-in, so expect `event_start` and `event_delta` previews only on the first connection, ahead of the complete `agent.message` event.

**Case 4: credential placement.** Store an environment variable credential in a vault and point the agent at a test server that echoes requests. The `injection_location` setting controlled where the value was substituted at egress, when the agent's outbound request leaves. Run the case for each supported placement (request headers, request body, both) and confirm that the value appears only where it was configured.